**Q: A colleague mentioned a "strict" option for Claude API tools. Is that a `tool_choice` setting that makes the model use my tool?**

No on both counts. Strict tool use is turned on inside the tool definition: add `"strict": true` to the entry that holds `name`, `description` and `input_schema`. It makes each completed tool call match the tool's `input_schema`, the JSON Schema that defines its parameters.

Whether a call happens is a separate matter, governed by `tool_choice`. On Claude Opus 5.6, for example, forced calls return a 400 error, so you use `auto` and prompt for the tool. Claude Opus 5.6 might still reply without calling it. With `"strict": true`, the calls it does complete match the schema.